**Reviewing a pull request that adds code execution to our Claude calls. The author wrote "no new endpoint, so Legacy ZDR is unaffected." Approve?**

That reasoning is wrong, so ask for a correction. Code execution does go through `/v1/messages`, yet it is not covered by legacy zero data retention (Legacy ZDR). The arrangement applies to the Claude Messages API only for features that the feature eligibility table lists as eligible, and any feature marked "No" there is excluded even when it uses the same endpoint. Code execution is one of those "No" features. The URL staying the same tells you nothing about coverage, so the review should check the table entry for each feature that the change adds.